To prepare a document for signing inside Claude, a user may need places for a signature, a date, or initials, and may need to set who receives it and in what sequence. The Jotform Sign plugin covers these needs. It adds those fields along with other fillable ones, and it sets up recipients, signing order, and approval workflows.